**Three things to save when a turn pauses on a thread**

Save three things on your side: the resumption token, the conversation, and the complete blocks that Claude has produced so far. The token is your responsibility from the start. The other two may look redundant, since the server holds the complete blocks, but that server copy expires well ahead of the token. This division of storage applies when the Claude API's Resumable Messages beta runs on a message thread.